# Which host serves each OAuth URL when an MCP tunnel carries the back-end calls

Two different callers take part in an OAuth flow for an MCP server behind an MCP tunnel on Claude Platform (research preview): the user's browser and Anthropic's back end. A source-IP allowlist on the authorization server breaks the flow when it shuts out the second caller. If you would rather not add Anthropic's egress ranges to the allowlist, keep the browser on your public hostname and move the back end's calls into the tunnel. The proxy needs an `auth` route to the authorization server for this.

Discovery metadata tells each caller where to go. In the authorization server's `/.well-known/oauth-authorization-server` response:

| Field | Value | Host |
| --- | --- | --- |
| `authorization_endpoint` | `https://<your-allowlisted-host>/authorize` | Existing public host, for the browser |
| `issuer` | `https://auth.<tunnel-domain>` | Tunnel |
| `token_endpoint` | `https://auth.<tunnel-domain>/token` | Tunnel |
| `registration_endpoint` | `https://auth.<tunnel-domain>/register` | Tunnel |

The same response carries `"code_challenge_methods_supported": ["S256"]`.

The MCP server publishes its own document at `/.well-known/oauth-protected-resource`. Both URLs in it use the tunnel's domain, and the authorization server entry matches the issuer above:

```json
{
  "resource": "https://mcp.<tunnel-domain>",
  "authorization_servers": ["https://auth.<tunnel-domain>"]
}
```

To confirm the setup, use a Managed Agent or the Messages API. A direct `curl https://<proxy>:8080` reports `wrong version number` by design, since the proxy listens for plaintext WebSocket and TLS runs within that stream.